Reviewing a bird-survey agent on Claude Fable 5.1, a developer counts sixty repeats of "Record uncertain sightings separately" in the stored history and drafts a cleanup job, assuming that each repeat is billed again on every request.

Each repeat was sent through the Claude API as a turn-scoped system message:

```json
{"role": "system", "content": "Record uncertain sightings separately.", "clear_at": "next_user_message"}
```

With the beta `mid-conversation-system-clear-at-2026-08-21`, which covers the same models and platforms as mid-conversation system messages, such a message renders for one turn and then stays in the transcript cleared. A cleared message costs no input tokens, so the cleanup saves nothing. It still counts as part of the prefix that prompt caching matches, so deleting it edits history: the cache misses from there, and on Claude Fable 5.1 later thinking blocks are invalidated. Old copies stay while fresh ones are appended.